**Questions and answers on app, RTMS, SIP and PAC operations in the Zoom Meetings API**

The Zoom plugin in anthropics/knowledge-work-plugins keeps an endpoint inventory for the Zoom Meetings API, grouped by tag, with all paths under `https://api.zoom.us/v2`. The answers below come from that inventory.

*What does the In-Meeting Apps tag contain?* It holds two operations that share the path `/meetings/{meetingId}/open_apps`. Sending `POST` adds a meeting app, under operation ID `meetingAppAdd`, and sending `DELETE` deletes a meeting app, under `meetingAppDelete`.

*Is the RTMS app status changed through that tag?* No. Real-Time Media Streams (RTMS) app status for a participant is updated with `PATCH /live_meetings/{meetingId}/rtms_app/status`. That operation, `meetingRTMSStatusUpdate`, is filed under the Meetings tag, and its path starts with `/live_meetings` rather than `/meetings`.

*Which method retrieves a meeting's SIP URI?* The method is `POST`, not `GET`. The request `POST /meetings/{meetingId}/sip_dialing` gets a meeting SIP URI with passcode, and its operation ID is `getSipDialingWithPasscode`. It also appears under the Meetings tag.

*How large is the PAC tag?* It has exactly one operation. `GET /users/{userId}/pac` lists a user's PAC accounts and is identified as `userPACs`. Its path is built on a user ID instead of a meeting ID.

*Where are the required scopes found?* Scope names are defined per operation and frequently use granular names, so the exact scopes should be checked on the operation's Zoom API Hub page before implementation.